**What does the material-contract-schedule skill in claude-for-legal actually do?**

It builds the material contracts disclosure schedule for an M&A deal. The material-contract-schedule skill belongs to the corporate-legal plugin, also called the Corporate Counsel plugin, in Anthropic's claude-for-legal repository on GitHub. The skill has Claude start from diligence findings, test the contracts against the definition of "Material Contract" in the purchase agreement, and lay out the result in the schedule format that the same agreement uses. As with everything the Corporate Counsel plugin produces, the output is a draft for attorney review and is not a legal conclusion.